**Q: I'm brand new to AI. Will the Claude Academy course for pK–12 teachers teach me all the basics, or should I take something else first?**

"AI Fluency for pK–12 educators" covers the foundational AI Fluency concepts only lightly, so expect an introduction to the basics and not a deep treatment. If you want a deeper understanding, you may wish to complete two other courses before you begin: "AI Fluency: Framework & Foundations," the Anthropic course that the educator curriculum builds on, and "AI Capabilities and Limitations." Taking them first is a suggestion for learners who want more depth.